**What runs a Sonnet task after its model is turned off**

The newest Sonnet that an organization still allows is usually what takes over when the organization turns off the Sonnet version a task was set to use. Such a task previously switched to Opus. The change, dated December 17, 2026 and part of release 2.1.352, applied to scheduled tasks in Claude Code on the web, with Sonnet as one example.